Someone who wants to talk to Claude from Messages.app on macOS needs something that carries iMessage conversations to Claude Code and brings the answers back. The Claude plugin marketplace on claude.com lists a plugin for that purpose under the name iMessage. Its listing describes it as an "iMessage channel for Claude Code," and the connection it provides is specific to macOS.